`CMA_INFERENCE__REGION` is the environment variable for `inference.region`, a setting that a self-hosted Claude Managed Agents server uses with the `bedrock` and `vertex` providers only. Its meaning follows the provider. With `bedrock` it is the AWS Region and is optional, because the server otherwise takes the Region found by the AWS SDK's default chain. With `vertex` it is the location in Google Cloud's Agent Platform and is required. The setting has no default value.